A dashboard that displays what an agent has done so far and what state its session is in gets that information from events the session itself sends back. Claude Managed Agents, which is in beta, sorts these received events into session events, span events and agent events. Two of the types that arrive this way are `session.status_idle` and `agent.message`.